The recorded `vN/` layout, one directory per round, is the required home for any number that a `/claude-api hillclimb` run reports about a Claude-powered app. Privately authored held-out cases and their raw results fall under the same requirement, and a run log on its own never satisfies it. Ephemeral environments add a step: on a CI runner, a remote session or any similar short-lived machine or session, each round's `vN/` is also copied to storage that survives it.